The final sync is the last memory store sync that a self-hosted Claude Managed Agents worker (beta) runs for a session. It starts when the session ends, or when the session has stayed idle for the worker's idle limit, which defaults to 60 seconds. The sync itself may run for up to 60 seconds, and any change still not uploaded at that point is lost. Afterward the worker removes the store directories it created.